**Q: My reading is that Anthropic's dpa-review skill counts a commercial DPA as defective if it covers health data but has no BAA flow-down. Correct?**

Yes, for protected health information (PHI) held by a HIPAA covered entity or business associate. The dpa-review skill, in the privacy-legal plugin of the claude-for-legal repository, states that "a commercial DPA without BAA flow-down for PHI is a defect." For such data it says the Data Processing Agreement needs a Business Associate Agreement (BAA) layered with or integrated into it per 45 C.F.R. § 164.504(e), a permitted-uses clause and subcontractor BAA flow-down. It also calls for breach notification timing aligned with HITECH, which it summarizes as 60 days to the covered entity, 60 days from the covered entity to HHS, and a 500+ threshold for media.